"Anthropic managed", in the name Claude Models on Google Cloud (Anthropic managed), describes who runs the service. You reach Claude through your Google Cloud project, while Anthropic operates the Claude API that answers the requests. Anthropic is also the party that manages rate limits for this offering. Using it gives your Google Cloud project a new Anthropic organization.